After a shared workshop laptop changed hands, a boatyard's IT script signed a carpenter out of Claude on all devices. The developer had no logging in the script yet and now wants confirmation from Claude's side that it went through.

Claude Enterprise records each completed Admin API member sign-out, a beta feature, as the event `org_user_trusted_devices_revoked`. An owner of the organization downloads the audit log export in claude.ai, and the developer searches it for that name.

Two details affect how to read the result. The **Sign out everywhere** action on the Members page writes the same event, so a matching entry could come from either route. Also, only sign-outs that complete reach the audit log, and a request that stops partway leaves no entry there. Sending the request again is safe. Organizations with the Compliance API can see partial attempts in the Activity Feed.